Finding the right file for a question about orders, customers or products is the job of a three-column table (Domain, Reference File, Use For) in the sample ShopCo skill from Anthropic's `data` plugin. Customer entities, lifetime value and cohorts lead to `references/customers.md`; catalog, inventory and categories lead to `references/products.md`; order tables lead to `references/orders.md`. This table is called Knowledge Base Navigation, and it sits in the main `SKILL.md`. A main file plus per-domain reference files is the layout shown in the example output of the `data-context-extractor` skill, where ShopCo is a fictional company.